**I want to decide when the next page of batches loads. Page-by-page option in anthropic-java?**

Three methods on the page object handle manual pagination in the Anthropic Java SDK. `items()` gives the current page's entries, `hasNextPage()` tells you whether another page exists, and `nextPage()` requests it. Process the items, break when `hasNextPage()` returns false, and otherwise reassign the variable:

```java
import com.anthropic.models.messages.batches.BatchListPage;
import com.anthropic.models.messages.batches.MessageBatch;

BatchListPage page = client.messages().batches().list();
while (true) {
    for (MessageBatch batch : page.items()) {
        IO.println(batch);
    }

    if (!page.hasNextPage()) {
        break;
    }

    page = page.nextPage();
}
```

Replace `IO.println` with `System.out.println` before JDK 25. If you only need every item in turn, `page.autoPager()` fetches the pages for you.